`/commit-push-pr` is the slash command in Anthropic's Commit Commands Plugin for Claude Code that commits, pushes and creates a pull request (PR) in one step. If the current branch is main, it first creates a new branch. It then stages and commits the changes with an appropriate message, pushes the branch to origin, creates the pull request using `gh pr create` and provides the PR URL. It is invoked as:

```bash
/commit-push-pr
```